**Is authorization in MCP some custom scheme, or is it based on something I already know?**

It is based on OAuth. The core authorization framework for the Model Context Protocol (MCP) is OAuth 2.1, in the IETF draft `draft-ietf-oauth-v2-1-13`. Any authorization or identity system that meets the requirements can be used with it.

The OAuth roles map onto three parties. The MCP server is the resource server, which validates access tokens and does not issue them. The MCP client is the OAuth client acting for a user. The authorization server authenticates the user and issues tokens.

Authorization is optional for MCP servers, and the OAuth flow applies to HTTP-based transports. A server on the stdio transport should retrieve credentials from the environment instead.